**What exactly is Notion, and what does Claude do inside it?**

Notion is a collaborative AI workspace where teams and AI agents work together. Millions of people use it, ranging from individuals to Fortune 100 companies. Anthropic's case study on Notion's use of Claude Managed Agents, a suite of composable APIs for building and deploying cloud-hosted agents, lists the company as a large software business located in North America. Across the Notion product, Claude powers AI features that help users with three kinds of everyday work: writing, searching and automating data entry.